**`stop_reason: "end_turn"` in programmatic tool calling**

`"end_turn"` is the `stop_reason` on the final response of a programmatic tool calling workflow on the Claude API, replacing the `"tool_use"` value seen while Claude's code waits for results. The feature requires code execution tool version `code_execution_20260120` or later. The final `content` has two blocks in order, the report of the completed code and then Claude's written answer:

```json
{
  "content": [
    {"type": "code_execution_tool_result", "tool_use_id": "srvtoolu_abc123",
     "content": {"type": "code_execution_result", "stdout": "...",
                 "stderr": "", "return_code": 0, "content": []}},
    {"type": "text", "text": "I've analyzed the purchase history from last quarter. ..."}
  ],
  "stop_reason": "end_turn"
}
```